**Why a Claude Code cloud session can hit the context limit**

Running into the context limit with no compaction having happened is possible in a Claude Code cloud session, but only on certain models. Those not affected get the conversation compacted automatically before the auto-compact window is full. The affected group has two parts. The first is Sonnet 4.6 and Opus 4.6 when they are used with extended context. The second is Claude Opus 4.5, Claude Sonnet 4.5, Claude Haiku 4.5, and any model earlier than those.